**I'm in the Claude Console via our cloud provider. What button takes me to the Verification Portal?**

Look for **Open Verification Portal** on the Grants or Programs page at https://platform.claude.com/settings/grants. That button is the route on two platforms, which differ in how you enter the Claude Console:

- **Claude Platform on AWS:** sign in to the Claude Console from AWS with the **Admin** role.
- **Claude Models on Google Cloud (Anthropic managed):** open the Claude Console from Google Cloud.

Inside the portal, an admin of the organization that creates your user profiles accepts the Platform Zero Data Retention terms under **Programs**. Accepting too early can give zero data retention to customers who aren't eligible, so learn how to separate eligible traffic first.